`environment_id` is the parameter that ties a Claude Managed Agents (beta) session to an environment, the configuration for the sandbox where the agent runs. Many sessions can pass the same ID, yet every one of them receives a separate sandbox instance, a fresh Linux container, and filesystem state is not shared among them. Running this Python SDK call twice produces two isolated sandboxes:

```python
session = client.beta.sessions.create(
    agent=agent.id,
    environment_id=environment.id,
)
```